Code that only watches for API errors will miss the case where a safety classifier declines a Claude Opus 5.6 request, because the API answers with a normal response. The place to look is the stop reason, which is set to `stop_reason: "refusal"`. A refusal category can be named in the same response, though the application shouldn't assume that one is always present.